**SEP-3392 transition: existing SEPs carry over**

SEP-3392 (Extension Lifecycle, created 2026-09-25) assigned maturity stages to Model Context Protocol (MCP) extensions that already existed, and it asked for no new SEP from them. Each extension's existing SEP counts as the SEP for its assigned stage, including SEP-2127 for `ext-server-card`. Identifiers and wire behavior stay the same. The older SEPs do not state an intended destination (Core or Stable), so the Extension Maintainers of each Beta extension record one on the extensions page, where every extension is listed with its stage.